# Code review: a feed query for configuration changes

A pull request adds a weekly digest of configuration changes, built on the Compliance API. The request under review:

```http
GET /v1/compliance/activities?activity_types[]=claude_organization_settings_updated&activity_types[]=claude_insights_resource_access_updated&exclude_activity_types[]=claude_insights_report_template_deleted
```

**Blocking.** `activity_types[]` cannot be combined with `exclude_activity_types[]`. Drop the exclusion and list only the types wanted. Smart Reports (`claude_insights_*`), plugin (`claude_plugin_*`) and Claude project (`claude_project_*`) types can all be named in `activity_types[]`.

**Labeling.** The digest titles every `claude_insights_resource_access_updated` entry "changed by admin". This type tracks a member's delegated Smart Reports scope, that is, the directory groups or the values of one directory attribute on which the member may run reports. Admins set and revoke it, but Smart Reports also revokes it as a system actor when the member leaves the organization.

**Coverage.** `claude_organization_settings_updated` says that organization settings were updated. Several other changes have types of their own and should be added:

- `claude_insights_report_template_created`, `claude_insights_report_template_updated` and `claude_insights_report_template_deleted`, for the templates that admins maintain as starting points for Smart Reports. The digest should not imply that reports vanished with a template: the deletion is permanent, but reports begun from it remain.
- `claude_plugin_listed_web_request_sites_accepted`, written when an admin accepts a plugin version's new sites for the organization so that Claude can reach them.
- `claude_project_tag_key_updated`, for a project tag key that was archived or reactivated, switched between any value and listed values only, or given a different setting for asking for a value on new projects or for allowing or requiring the key on chats and sessions.